**Turning on async compaction in the Python SDK**

Async compaction, another name for background compaction, asks Claude for a conversation summary while new turns keep flowing on the full history. The feature is in beta and limited to select models, so a Messages API request that uses it has to include the `compact-2026-09-04` beta header. The Anthropic Python SDK takes the value in `betas`. Claude Platform uses beta headers to grant access to experimental features and new model capabilities ahead of their arrival in the standard API.

```python
summary = client.beta.messages.create(
    model="claude-opus-5-6",
    max_tokens=16000,
    betas=["compact-2026-09-04"],
    messages=history.copy(),
    compaction={"type": "summarize"},
)
```